A team deploying on Vertex AI, Microsoft Foundry or Amazon Bedrock has no access to the beta `fallbacks` request parameter, the server-side way to retry a refused request on a different model. Claude Platform on AWS is a slightly different case: the parameter is not listed for it in the docs. On all four, the fallback is set up on the client side instead, by registering a TypeScript SDK middleware named `betaRefusalFallbackMiddleware` on the client.